**Delete Plugin (Claude API)**

Delete Plugin, one of the Claude API's beta Organization endpoints, permanently deletes a Plugin and every version it holds, exactly as when an administrator deletes it in claude.ai. The Plugin may belong to the organization or to a member, including a member who has since left. Anthropic's documentation warns: "Do not delete a Plugin only because your pipeline did not create it: a member or an administrator might have added it in claude.ai."

```
DELETE /v1/organizations/plugins/{plugin_id}
```